`lot_number` is a field on a nonconformance report (NCR) in the claude-for-manufacturing plugin of anthropics/claude-plugins-official, and it may be null. The plugin's NCR contract states what the consuming skill, `root-cause-capa`, does when it is absent: the skill degrades rather than blocks. Lot-clustering analysis cannot run, and as a result a supplier-caused determination cannot be reached on lot evidence.